Field managers at a construction firm start Cowork tasks from their phones and browsers. An internal-tools developer wants a weekly digest of what kinds of work they delegate, and has been asking for screenshots.

The Compliance API supplies the text directly. On August 3, 2026, it began returning transcripts of Cowork sessions started on claude.ai web or mobile, in beta for Claude Enterprise organizations. Requests use the existing Compliance Access Key with the `read:compliance_user_data` scope.

```
GET /v1/compliance/apps/sessions/remote
GET /v1/compliance/apps/sessions/remote/{session_id}/messages
```

The digest job calls the first endpoint to list sessions, then the second for each session's transcript. On August 26, 2026, the Compliance API session endpoints left beta for Cowork and Claude Code sessions.